**Before, during and after: what a scheduled run waits for and holds**

A scheduled deployment in self-hosted Claude Managed Agents, which your Anthropic account team grants on request, starts a new session at each set time. Following one run from due time to cleanup shows where it consumes time and capacity.

**Before the start.** People take priority. When every server is busy, the run holds back for as long as 30 minutes so their messages go first, and then it starts. Several due times that fall within this wait collapse into one run. Operators who see such delays often can add a server or raise `scheduler.max_concurrent_turns`.

A temporary error, such as a rate limit, is handled differently. The server tries again at 2-minute intervals for up to an hour. Frequency decides eligibility: an hourly or daily schedule is retried, while one that runs every 30 minutes is not, because schedules more frequent than hourly get no retries.

**During the session.** The run can stop for a person, and a wait for approval can tie up a worker for an hour. Two measures address this. Choose tools that need no approval, and state in the run's first message that no one is there to answer questions.

**After the finish.** The session remains, since the server doesn't archive the sessions of finished runs. On Kubernetes it keeps a volume of 10 GiB unless `sandbox.workspace.size` is changed. Twenty-four runs a day at that size add 240 GiB daily, or 1,680 GiB in a week, until you free the sessions' volumes.